`tool_choice` set to `none` prevents Claude from calling any tools in a Messages API request. Anthropic added support for that option on February 27, 2025. A second change came in the same Claude API update: requests that included `tool_use` and `tool_result` blocks were no longer required to provide any `tools`. One part of the update gave developers a way to block tool calls, and the other removed a requirement from requests that carry tool blocks.